A comment from a new account linking its own blog may count as promotional or may not. That borderline case was the only wrong decision out of 22 labeled samples, drawn from ad creatives, product listings, and comments and reviews, which leaves 21 correct. The recommended remedy touches neither the rule engine nor the rules: one field description in the schema gets sharpened. Anthropic's cookbook "Content policy enforcement with Claude" reports this result, and its notebook `guide.ipynb` walks through why the miss happens.